A game studio runs a build-fixing agent on Claude Managed Agents. The prototype edited files and ran shell commands in a `cloud` environment without any execution code from the team. Now they plan to move it onto their own machines and wonder who will carry out those commands.

The answer depends on the environment type. In a `cloud` environment, Anthropic runs the prebuilt tools of `agent_toolset_20260401` on the session's container. With a `self_hosted` environment, the studio's own worker supplies and runs the file and bash tools. Moving to `self_hosted` therefore means the team needs a worker that executes shell commands, file reads and file edits for the agent.

The two web tools are the exception: `web_search` and `web_fetch` stay on Anthropic's servers in either environment type.